An MCP server whose address lies in a Kubernetes Service range outside RFC 1918 can make the proxy of a Claude Enterprise MCP tunnel stack log `IP validation failed`. Such an address is legitimate and can be allowed in `upstream.allowed_ips`, while an address that isn't legitimate should stay blocked. Two shortcuts, `disable_ip_validation` and a `0.0.0.0/0` entry, should be avoided. Either one strips `mcp-proxy` of its defense against server-side request forgery, which is IP validation.